**Q: To tidy history, I overwrite an async tool's old "in progress" result with the final output. Is that safe with preserved thinking in Claude?**

It can fail the prefix check. Editing a result that comes before a response with a thinking block is one of the risky edits on the Claude Messages API. Send the final output as a late result at the end of `messages`, which passes the check.

Other edits that can fail it include:

- adding the wait tool entry or editing it
- after a compaction summary, dropping or editing a call that was still running at that point
- dropping or editing that call's latest result before the summary

What happens after a failed check depends on the model.